An engineering consultancy added upload scanning to the service that already screens its employees' Claude prompts and tool calls. The new scanner often times out on big files. The team shrugged, believing the damage was limited to uploads, until prompt screening went quiet too.

Inference hooks, a Claude Enterprise-only feature, sends an organization's AI security server three kinds of request: prompt frames, tool call frames, and file frames. All three feed a single circuit breaker, the mechanism that stops enforcement after sustained webhook failures such as timeouts or non-200 responses. A failure on any frame kind counts toward it, so failing file frames can halt every check, including those on prompts and tool calls.

The file path therefore needs the same reliability as the prompt path. One request is exempt: the test prompt from **Test connection** does not count toward the breaker.